**Q: Our Linux workstations run Claude Desktop against Amazon Bedrock. Where do I put the organization ID so people's chats come across to Claude Enterprise?**

Edit the root-owned file `/etc/claude-desktop/managed-settings.json`. Add `importThirdPartyHistoryIntoOrgUUID` at the top level of the object that is already there, beside your other keys. Its value is the **Organization ID** from **Organization settings > Organization and access**, without braces. On Linux the ID goes in quotation marks as a JSON string, unlike the Windows registry or a macOS profile, where it has none.

```json
{
  "importThirdPartyHistoryIntoOrgUUID": "YOUR-ORGANIZATION-UUID",
  "forceLoginOrgUUID": "YOUR-ORGANIZATION-UUID"
}
```

The second key, `forceLoginOrgUUID`, is optional. With it set to the same ID, Claude Desktop blocks Claude accounts that aren't in that organization, such as personal accounts, where nothing would migrate.